Users who want an SSH host in Claude Desktop for Windows to use the OpenSSH client instead of the app's built-in SSH client may try deleting the host's connection and recreating it at the same address, or changing its details. Neither approach moves the host. What releases hosts that earlier use kept on the built-in client is one successful connection with `sshTransport` set to `system-openssh`, on a device whose OpenSSH client is usable, rather than an edit to the saved connection.